Checking that a customer-held Enterprise Frontier Safeguards (EFS) S3 bucket works, at "Test setup" and afterwards, uses a role whose object writes and deletes stay inside `verify/` and `safeguards-data/verify/`. There it has `s3:PutObject`, `s3:GetObject`, `s3:GetObjectVersion`, `s3:DeleteObject`, `s3:DeleteObjectVersion` and version listing. Beyond those folders, it reads the bucket's configuration and, within the inventory folders, can open just the `manifest.json` and `manifest.checksum` files. Anthropic's CloudFormation template names this role `anthropic-efs-${RoleDigest}-verify`, RoleDigest being the stack's 20-character value, and has it accept the source identity `anthropic-efs-verify`.